**I already use top-level `cache_control` everywhere on the Claude API. Can I just add `max_tokens: 0` to pre-warm?**

That combination won't warm the entry you need. A single top-level `cache_control` field turns on automatic caching, which places the breakpoint on the last block. In a pre-warm request, which fills the prompt cache before real traffic arrives, the last block is the placeholder user message. The entry would be keyed to that placeholder, and follow-up requests would miss it.

Cache pre-warming calls for an explicit cache breakpoint, meaning `cache_control` set directly on an individual content block. Put `"cache_control": {"type": "ephemeral"}` on the last block your real requests share, typically the system prompt or tool definitions.